`autoModeRules` is a managed-configuration key of Claude Desktop on 3P, the Claude Desktop app running in third-party mode. Available since version 6.28899.2, it takes an object that tells Auto mode what the organization trusts and adds rules for what Auto mode blocks and allows. Auto mode is the mode in which Claude decides which actions need approval. The object is written the same way as the value of `autoMode` in Claude Code's settings, and it can be at most 16,384 characters long. In the app the key is named "Auto mode rules."